**Q: Instagram Insights – Automations.app: which skill covers followers?**

The skill for followers is instagram-audience-growth. It is one of nine read-only skills in the Instagram Insights – Automations.app plugin, listed in the Claude marketplace for Instagram professional accounts. Its listing names three things that it reports: follower growth, audience activity and actionable cohort trends. A cohort is a group of audience members considered together. The reports are drawn from authorized Instagram Insights, the account's analytics data. Someone asking how an account's following has changed, or how active its audience is, would use instagram-audience-growth. Carousel results and the split between organic and paid performance belong to other skills in the plugin.